Before packaging his podcast network's show-notes conventions for Claude, a developer spends an afternoon on a long system prompt that explains how such instruction files must be laid out. He assumes Claude needs teaching first.

He can delete that prompt. What he wants is an Agent Skill, and Claude models handle the Skill format and structure natively. Neither a special system prompt nor a "writing skills" skill is required to get Claude's help with creating one. When asked to create a Skill, Claude generates properly structured `SKILL.md` content, with appropriate frontmatter and body content.

After working through one episode's notes with Claude by normal prompting, he can simply ask:

```text
Create a Skill that captures the show-notes pattern we just used.
Include the section order, the timestamp format, and the rule about crediting guests.
```

His next job is to review the draft for unnecessary explanations.